Leftovers from other setups can stop the `ant` CLI (1.42.0 or later; `ant apply` needs newer) from using Claude Platform on AWS, because the first credential matched wins and several rank higher. A Google Cloud experiment may have left `ANTHROPIC_GOOGLE_CLOUD_PROJECT`, `ANTHROPIC_GOOGLE_CLOUD_WORKSPACE_ID` or `ANTHROPIC_GOOGLE_CLOUD_LOCATION` behind. Federation variables take precedence too, as do `ANTHROPIC_API_KEY`, `ANTHROPIC_AUTH_TOKEN`, `ANTHROPIC_PROFILE` and the `--profile` flag. Clear each of those variables, drop the flag, and confirm that AWS won by running `ant auth status`.